The P&L (profit-and-loss) narrative example in the month-end-prep skill of Anthropic's Small Business plugin flags customer deposits taken on an order that has not shipped yet. The sample narrative tells the owner that such deposits are not revenue until delivery. In listing what makes the narrative work, the example describes this as "a common SMB blind spot", meaning something that small businesses often overlook.